**Is there an infrastructure-as-code option for Claude Platform?**

*We keep everything else in Terraform, and I'd love to stop setting up workspaces and agents by hand. Does Anthropic have anything for that?*

Anthropic launched a Terraform provider for Claude Platform in beta on December 3, 2026. You install it from the Terraform Registry, where its source address is `anthropics/anthropic`.

It handles two families of resources. The first is organization resources, for example workspaces, service accounts, Workload Identity Federation issuers, and federation rules. The second is Claude Managed Agents resources, for example agents, environments, vaults, and skills. Both the workspaces and the agents you mentioned can therefore be managed as code alongside the rest of your infrastructure.